With the memory tool, Claude asks for file operations such as create, read, update and delete, and the developer's application runs them against its own storage. Memory storage is therefore client-side, and the developer controls data retention for it. Claude Platform gives this arrangement as the detail behind the tool's zero data retention status, in the words "Client-side memory storage where you control data retention." The status itself is eligible, with restrictions that apply to Covered Models.